# Credential fields and bootstrap consent in Claude Desktop on 3P

When Claude Desktop on 3P (19.9903.0 or later) connects to Claude Platform on AWS, each field in the **Connection** section sets a configuration key, and the authentication method decides which credential fields are needed.

The API key method has a single credential field. **AWS API key** sets `inferenceAnthropicAwsApiKey` and holds a key generated in the AWS Console, not the Claude Console.

A helper script keeps the key out of the configuration by printing it on the device. **Helper script** sets `inferenceCredentialHelper` to the script's absolute path. An organization with macOS and Windows devices puts the absolute Windows path in a second, optional field, **Helper script (Windows)**, which sets `inferenceCredentialHelperWindows`.

AWS sign-in, where each person signs in through IAM Identity Center, takes four fields. **AWS SSO start URL** (`inferenceBedrockSsoStartUrl`) is the AWS access portal's address, for example `https://d-xxxxxxxxxx.awsapps.com/start`. **AWS SSO region** (`inferenceBedrockSsoRegion`) names the region where IAM Identity Center is turned on, which need not match **Workspace region**. **AWS SSO account ID** (`inferenceBedrockSsoAccountId`) is the account's 12-digit ID. **AWS SSO role name** (`inferenceBedrockSsoRoleName`) is the name of the permission set, such as `ClaudeInference`.

A bootstrap server is one of the ways to configure this provider, alongside the app, MDM, and the Enterprise Admin Console. With a bootstrap server, certain keys require the user's consent. Among them are the keys for all the **AWS SSO** fields and for both **Helper script** paths. The list also covers **Workspace ID** and the three AWS profile fields: **AWS profile name**, **AWS config directory**, and **AWS CLI path**.